Some tools on the Claude API come with a name, a schema and a usage pattern already fixed by Anthropic, yet nothing happens until the developer's own code carries out the call that Claude emits. That code is called the harness. A developer who adopts such a tool does not design its interface but does run it, and Anthropic offers reference implementations to work from. Tools with this arrangement are Anthropic-provided client-side tools.